**Connecting Office to an existing model gateway**

At a software company, all model traffic already passes through a LiteLLM server run by the platform team. The sales staff now want Claude in PowerPoint, and the platform engineer wonders which new cloud resources he must get approved first.

The setup wizard creates none for him. Claude for M365 has an LLM gateway connection path, in which the add-in's requests route through the organization's gateway (LiteLLM, Portkey, Kong and others) to its chosen provider. For this path, the wizard in the `claude-for-msft-365-install` plugin provisions no cloud resources. He runs it from inside Claude:

```
/claude-for-msft-365-install:setup
```

The wizard collects the gateway URL and token, determines the API format, generates the add-in manifest (the XML file that configures the add-in) and handles Azure admin consent. He should have the URL and token ready before starting.